Access to Claude 3 Haiku, Claude 3 Sonnet and Claude 3 Opus, the whole Claude 3 model family, reached developers on every plan of Sourcegraph's AI coding assistant in 2024. Picking Claude was not new for those developers. Since its first release, the assistant, called Cody, had let them choose Claude as the large language model behind its features.